To read which tags one project carries, an administrator at an eligible Claude Enterprise organization sends a `GET` request to `/v1/organizations/apps/projects/{claude_project_id}/tags`, with the project's ID in place of the placeholder. Tagging is not possible for every project, so it matters which project is being queried. This beta operation in the Claude Admin API is named Get Project Tags.